**Q: I've got a CSV of companies and want to add each one's CEO and funding without looking them up by hand. Can Claude's Parallel plugin do that?**

That is the job of the `parallel-data-enrichment` skill in the Parallel plugin for Claude. It performs bulk data enrichment, which means adding web-sourced fields to an existing list. The skill's description gives CEO names, funding and contact info as examples of such fields, so both of your columns are named cases.

The lists can be of companies, people, or products. The skill is meant for enriching CSV files or inline data, so a file like yours works as input. Its description also says it supports multi-turn use.